The Medidata connector is added to a Claude organization by an Organization Owner on a Team or Enterprise plan. The connector links Claude to Medidata platform data for clinical trial site selection and platform support. The owner follows four steps:

1. Navigate to Admin settings > Connectors.
2. Click "Browse connectors".
3. Click "Medidata".
4. Click "Add to your team".